**Q: New to this repo. What does the k12-lesson-differentiation skill's `differentiation.json` look like at the top level?**

It has three parts. `theme` carries a `primary` color, `shared` holds content registered once, and `documents[]` is an array of four entries, one for the teacher plan and one for each tier worksheet. Every document is authored as free-form `sections`, and each section is a `heading` plus `blocks`. In outline, trimmed from the schema in Anthropic's skill:

```
theme: {primary: "#…"}
shared:
  subject, grade, standard_code, standard_text        (required identity)
documents[]: {id: teacher_plan|worksheet_group_a|worksheet_group_b|worksheet_group_c,
              audience: teacher|student, eyebrow, title, meta, orientation?: landscape,
              sections[]: {heading, blocks[]}}
```

For a filled-in worked example, the skill includes `references/example_differentiation.json`.